**Why a paused reply can hold no finished text**

A speechwriting app saves whatever Claude returns as the user's draft. One customer asks for an hour-long keynote and finds a blank page in her history, although the request didn't fail.

The app has enabled Resumable Messages, the Claude Platform beta (header `resumption-2026-10-08`) that lets a turn pause and be resumed. When such a response stops at `max_tokens` or at the server timeout, its `content` field carries only the blocks that completed. The keynote was one text block that was still in progress, so no block had completed and `content` came back empty.

The save step therefore shouldn't assume that `content` has a first item, and it shouldn't treat an empty `content` as a finished draft. It looks at `stop_details.resumption`: a type of `available` comes with a token and means that the turn can be resumed.